A hotel concierge bot has a home-made throttle that adds up every token sent to the Claude API and pauses near the limit. It pauses often, although the API never returns a 429. The bot uses prompt caching, which lets repeated content such as the hotel guide be read from a cache, and the throttle is overcounting.

The API's default input tokens per minute (ITPM) limits count only uncached input:

| Field | Meaning | Counts toward ITPM |
| --- | --- | --- |
| `input_tokens` | After the last cache breakpoint | Yes |
| `cache_creation_input_tokens` | Being written to cache | Yes |
| `cache_read_input_tokens` | Read from cache | No |

The throttle should sum only the first two fields. The API itself estimates ITPM usage when a request begins, then adjusts that estimate during the request to match the input tokens actually used.